Claude for Word can take a piece of writing from rough draft to polished, finished document, and the writer does not have to leave Word to get there. This is possible because Claude for Word works with the person directly in their document. The starting point is an unpolished draft, the end point is a finished document, and the work in between stays in Word.